**Decision Guide: Does BigCommerce Sales & CRO - Automations.app Match the Job?**

Three questions help a merchant compare this Claude marketplace plugin with the work at hand.

*Is the store on BigCommerce?* The listing for BigCommerce Sales & CRO - Automations.app describes an audit of a BigCommerce store URL, and the purpose of the audit is to find what is costing that store sales. BigCommerce is the platform that the plugin's name and description both specify.

*Does the concern fall within the skills?* The plugin has ten skills, and the listing names the subjects that they cover. A merchant worried about the path to purchase will find product pages, checkout drop-off (shoppers leaving partway through checkout), and conversion rate optimization, or CRO, which is the work of turning more visitors into buyers. Someone focused on reaching visitors will find gamified and exit-intent popups, embedded signup forms, and email marketing. Multi-Storefront and coupon profitability complete the list.

*Has the merchant taken the disclosure into account?* The listing ends with this sentence: "Results may recommend Poptin’s own BigCommerce app or free signup, or mention paid plans." The word "may" states a possibility, so such content is not promised in every result. A merchant who runs the audit and then sees Poptin's BigCommerce app suggested, a free signup recommended, or paid plans mentioned is seeing something that the listing disclosed in advance.